To learn which page was retrieved, what it said and when it was read, inspect the Messages API response after a successful call to the Claude API's web fetch tool. The fetched address sits in `url`, the retrieved material arrives as a document block in `content`, and the time of retrieval appears in `retrieved_at`, with a value such as `"2025-08-25T10:30:00Z"`. All three belong to an object whose `type` is `"web_fetch_result"`. That object is itself the `content` of a `web_fetch_tool_result` block, which also has a `tool_use_id`.